**Q: A colleague told me Anthropic's lesson differentiation skill won't accept "just give the advanced kids more of it" as a science extension. True?**

Your colleague is right. The science reference for the `k12-lesson-differentiation` skill sets a quality test for extensions given to above-level students. Every one has to answer this question: "what new thinking does this require that the at-level student isn't already doing?"

Three kinds of extension fail that test and are rejected outright: more of the same investigation, a longer worksheet, or a notation swap only. Adding extra rounds of an identical task, for instance, would not qualify, because the above-level student would be doing the same thinking as the at-level student, only for longer.